**Q: Do sessions I start from Claude Code's agent view run in the cloud? Can I power off my laptop and let them finish overnight?**

No. Background sessions in agent view (opened with `claude agents`, currently in research preview) are local and run on your own machine. They keep going when you close agent view, and they are preserved when the machine sleeps, but a shutdown stops them.

After the machine is back on, run `claude agents` to see those sessions again. If you want sessions that run in a managed cloud environment instead of on your computer, use Claude Code in the cloud.